The **Appearance** tab in the Claude Console is one of two places to set the homepage of a Linked billing app (Claude Platform OAuth, beta); the other is the **Prove your domain** step in the checklist on the app's page. The homepage must be set before you publish, and it must be on a domain of your own. A shared domain that belongs to a hosting service doesn't qualify. You also need the ability to edit the domain's DNS records, except when your organization has proven that domain already.